Each Claude Academy enrollment record returned by the Admin API shows when it last changed. According to Anthropic, this information can tell an organization when someone started a course or withdrew from one. The records come from the read-only endpoint `GET /v1/organizations/academy/enrollments`, which eligible Claude Enterprise organizations can use for courses that count toward the organization.